**Q: The test score went up this round and the report built cleanly. Anything stopping me from forwarding it now?**

One check remains. Before sharing a report from the claude-api skill's `/claude-api hillclimb` loop, inspect the new round's row in the status table, and in the Summary tab too if you use the full viewer (`build-report.mjs`). Every metric and performance column has to pass three tests: it is present, its value is plausible, and it fits the change made that round.

The third test is easy to skip when the score looks good. Suppose you added a rule meant to make the agent search more often, yet the tool-calls column stayed flat. A column that fails to move the way the change predicts is treated as a runner bug, not a finding.